**`parentSettingsBehavior` set to `"merge"`**

`parentSettingsBehavior` is the Claude Code managed settings key that lets an organization's Claude Desktop policy apply on a device. It is the fix when the managed settings come from a `managed-settings.json` file, a configuration profile, a registry policy, or server-managed settings. Set it to `"merge"` in each of these that holds the Claude Code policy, because Claude Code reads the key only from the highest-priority one that the session uses.

```json
{
  "parentSettingsBehavior": "merge"
}
```

The key doesn't help when a `policyHelper` supplies the settings.